**Wanting a different palette in Claude Code: where it works**

Someone who wants Claude Code to look cream in light mode or dark brown in dark mode can recolor the Desktop app's Code tab. The same change doesn't carry over to terminal sessions, where Claude Code's own colors stay in place. First confirm that the Code tab runs Claude Code v2.1.324 or newer, a minimum that holds whether you describe the palette to Claude or write the code by hand. The feature that applies the new palette is a mod, a plugin whose code changes parts of Claude Code's interface.